A cloud administrator at a small startup wants the AWS resources of a demo named after her team's project, and she wants logs kept for a different length of time. The CDK stack in Anthropic's archived riv2025-long-horizon-coding-agent-demo takes such settings as context variables, passed when deploying infrastructure in this form:

```bash
--context key=value
```

Three variables cover naming and logs:

- `projectName` defaults to `claude-code` and is the prefix for all AWS resource names.
- `environment` defaults to `reinvent` and is a suffix that affects secret paths and the stack name.
- `logRetentionDays` defaults to `7` and sets the CloudWatch log retention period.

She sets `projectName` for the naming and `logRetentionDays` for the logs. If she also changes `environment`, the secret paths and the stack name change along with it.